A contractor joining a project midway asks whether the API migration was ever approved. All the search finds is an old, casual chat mention. A confident yes or no could send him down the wrong path.

The knowledge-synthesis skill in Anthropic's enterprise-search plugin counts confidence as low when the data is old, the source is informal or the signals conflict. Its example shows how Claude words such an answer, with ~~chat standing for a connected chat tool:

```
I found a reference to an API migration discussion from three months ago
in ~~chat, but I couldn't find a formal decision document. The information
may be outdated. You might want to check with the team for current status.
```

In that reply Claude reports what it found, says no formal decision document turned up, warns that the information may be outdated, and suggests checking with the team for current status.